**How do we buy Lovable, and does our existing Anthropic commitment count toward it?**

Lovable, the app building platform powered by Claude, is available for purchase through the Claude Marketplace. As for the commitment, the answer is yes: if your organization has an existing Anthropic commitment, you can apply it to buying Lovable there. That option is conditional on already having such a commitment with Anthropic. For working out how to proceed, Lovable's listing in the Claude Marketplace tells buyers to "Contact our team to find the right path for your organization."